# Troubleshooting Identity Problems in a Claude Enterprise Setup

**No groups appear in Claude.** Claude Enterprise reads groups from your identity provider (IdP), such as Okta or Microsoft Entra ID. If the IdP connection is not configured, no sync takes place. Check the provisioning app next. It is set up in the identity provider and forms the IdP side of the sync, and groups don't push to Claude without it.

**You are hunting for the place to add someone to a synced group.** Look in the identity provider, which holds group definitions and membership. Organization settings in Claude Enterprise are where you change a group's permissions. Confusing these two places is a common mistake.

**An admin lost access after IdP role mappings were saved.** A role mapping links a group in the identity provider to a role in Claude. Once mappings are on, assigning the role directly is not enough to bring access back. Only the Primary Owner can restore it, and the Primary Owner is never auto-removed. To prevent the problem, place at least two Owners in the group mapped to Owner before the mapping is saved.

**An employee uses Claude with a work email, but your controls don't reach the account.** Check whether your domain has been claimed. Until claiming is on, people on your domain can sign up outside the organization. Non-Enterprise accounts that employees created earlier with a work address also remain outside, together with everything done in them. Claiming cannot be reversed, so warn the affected members before you initiate it.